An engineer at an insurance company is building a tool that agents will open inside the desktop program where they handle customer conversations. That program is the Zoom Contact Center desktop client, and he is unsure whether he should be reading about website widgets or mobile libraries.

For his case the `build-zoom-contact-center-app` skill points to neither. The skill, part of the partner-built Zoom plugin in the anthropics/knowledge-work-plugins repository, has a routing guardrail, a short set of rules that match a request to the right material. Its first rule tells Claude that when a user is building an app inside the Zoom Contact Center desktop client, it should stay on the Zoom Apps SDK path and use this skill together with the `zoom-apps-sdk` skill. The web, Android and iOS platform skills are for website embeds and native SDK binaries.